Claude Managed Agents sessions sometimes have their token usage attributed to an Anthropic-managed service account in the Usage and Cost Analytics API (beta). That account appears as the `actor`, the identity credited with a request, under an ID of the form `svac_...`. It isn't listed with the service accounts that the organization creates, and its usage has `api_key_id: null`. Only some sessions are attributed this way.